A freelance translator named Tomasz quotes jobs before he starts them, bills afterward, tracks what he spends on software, and records what clients pay. He wants to know whether an AI assistant could handle all of those records or only the bills.

The Zoho Invoice MCP connector, a plugin in the Claude marketplace that lets AI assistants manage invoicing and payment data using natural language, covers more than invoices. Its listing says it can create, retrieve, update and manage five kinds of records: invoices, customers, estimates, expenses and payments. For Tomasz, the quotes correspond to estimates, his clients to customers, and his software costs to expenses. By the listing's account, the connector can look up existing records and also make new ones or change them, so it is not limited to reading.